**New to Claude Managed Agents here. What do I send to talk to the agent, give it a goal, or make it stop?**

Three user events in the Managed Agents beta cover those needs. Send `user.message` to talk to the agent; its content can be text, images or documents. To set a goal, use `user.define_outcome`, which defines an outcome, meaning a result that the agent works toward. To halt the agent while it is running, send `user.interrupt`.

The interrupt has a limit that matters if your session's agent has dynamic workflows turned on. A `user.interrupt` stops the agent, but no workflow run is ended by it. Don't treat an interrupt as a way to finish off the session's workflow runs.